**Why would a non-beta API ask for a beta header in one spot?**

*The Claude Files API left beta, so I expected every files call to be header-free. A teammate insists that pulling up the files of a single agent session is different. Who wins?*

Your teammate does. The Files API is out of beta and normally needs no beta header, but one use of it reaches into Claude Managed Agents, which is still in beta. When you filter `files.list` by `scope_id`, passing a session's ID so that the listing is scoped to that session, the request requires `managed-agents-2026-04-01`. The requirement comes from the `scope_id` filter. The old Files value `files-api-2025-04-14` is a different header: the Files API no longer needs it, and sending it returns the old beta response shapes.